**Q: New to Claude Code plugins here. What is a "marketplace source," and do I have to write one myself?**

A marketplace source is an object telling Claude Code where to fetch a `marketplace.json`, the file that defines a plugin marketplace. Who writes it depends on where it's used:

- Running `claude plugin marketplace add` builds the source from the string you pass, so you write no object at all.
- In the `extraKnownMarketplaces` setting, you write it by hand as the `source` object.
- In `strictKnownMarketplaces` (the allowlist) and `blockedMarketplaces` (the blocklist), administrators write sources as policy.

Don't confuse it with a plugin source, which sits in each plugin entry inside `marketplace.json` and says where Claude Code fetches that one plugin.